**Half a quiz: handling cut-off JSON**

Trivia nights run on an app that requests twenty questions as JSON from `claude-opus-5-6` through an official OpenAI SDK, using `response_format`. Sometimes the parser crashes, and the developer has been appending closing brackets to rescue the output.

The OpenAI SDK compatibility layer for the Claude API signals this case. When a `response_format` request ends with `finish_reason: "length"`, the JSON can be cut short or missing altogether. On models later than Claude 5.5, the same value can also mean that the response does not match the schema.

The handling has two steps:

1. Throw the response away and send the request again with a higher `max_tokens` or `max_completion_tokens`.
2. If `finish_reason` is `"length"` again, stop resending. Check that the prompt and the schema ask for the same keys and values.